Several designers at an architecture firm asked for Claude to be connected to their project tracker. Their manager, Luis, heard that an administrator had dealt with the requests, but he doesn't know whether the answer was yes or how many requests it covered. The firm's IT generalist offers to look it up.

The place to look is the Compliance API activity feed. When an admin approves or dismisses pending member requests to enable an MCP (Model Context Protocol) connector, the feed records `admin_connector_request_resolved`:

```http
GET /v1/compliance/activities?activity_types[]=admin_connector_request_resolved
```

Three fields answer Luis's questions. `decision` is `"approved"`, `"dismissed"` or `"unspecified"`. `mcp_server_id` is a string, which the IT generalist matches against the tracker's connector, and `resolved_count` is a number. The record also has an `actor` object and an optional `created_at` time.